A tools maintainer finds that most Java programs run normally in her Linux sandbox, apart from an extra line on stderr, but one utility packaged with a trimmed-down Java runtime will not start at all.

Both effects come from the proxy agent that Anthropic Sandbox Runtime (srt) injects into JVMs through `JAVA_TOOL_OPTIONS` on macOS and Linux. Every JVM prints a `Picked up JAVA_TOOL_OPTIONS: …` line to stderr as a result. A jlink'd runtime built without the `java.instrument` module cannot load agents, so it refuses to start under the sandbox. For such a tool she unsets `JAVA_TOOL_OPTIONS` in the command. Her other settings survive the injection: explicit `-D` proxy properties on the JVM command line still win, and an inherited `JAVA_TOOL_OPTIONS` is preserved unless it is a denied credential env var.